**Q: TRES Finance Cost Basis Roll Forward: what's in it?**

It bridges opening cost basis to closing cost basis. The API type is `COST_BASIS_ROLL_FORWARD` and the category is Cost Basis Reports, as recorded in the catalog of the `tres-report-advisor` skill in the TRES Finance plugin for Claude Code. There are three tabs: Summary, Inventory Reconciliation and raw_data, the last with 29 columns. Columns include Open/Close Cost Basis ($), Open/Close Inventory (T), Realized Gains ($), Unrealized Gains ($) and Check columns. Acquisitions, Disposals and Fees each appear as (T/$), meaning in both token units and dollars.